**Does the identifier in the activity feed let someone redeem a provisioning link?**

Redemption of a Claude Code agent proxy provisioning link, through which a teammate submits a credential to a profile without being an owner, needs an org-member session. Possessing the link's identifier is therefore not enough on its own, and the value does not act as a bearer credential. The Compliance API exposes it purely for correlation, such as matching the link's creation to its later events in `GET /v1/compliance/activities`. On the `ccr_agent_proxy_provisioning_link_generated` activity, this identifier is the `link_id` field.